**Troubleshooting: an eval round returns many zero scores**

*Context.* Eval hill-climbing (`/claude-api hillclimb`) re-runs a fixed eval on a Claude-powered app after each change. A round comes back with many zeros, and it is unclear whether the change or the infrastructure is responsible.

*First check.* Open `errors.jsonl`, which holds the round's infrastructure health: retries, timeouts and served-model mismatches. Compare it with the baseline's. When the two error profiles differ grossly, void the round and rerun it. Its score is not a comparable data point.

*Cause 1: a rejected configuration.* If the round changed `effort`, a model parameter or a tool config, the server validates that value at create or call time. A runner can hide the resulting error by turning it into retries or scored zeros and continuing over the full set. To prevent this, run a single case before the pass and verify that the setting is accepted, and echoed back if the response shows it. An obvious validation error at that stage is the inexpensive way to fail.

*Cause 2: retries under shared quota.* Concurrency up to the rate limit is the recommended setting, because pass duration sets the pace of the loop. It is safe only when retries back off with jitter. With a hot retry loop and a shared quota, someone else's burst shows up as your zeros. Fix the backoff, then keep concurrency high.

*Prevention.* Ahead of any unattended or expensive pass, run one canary case and compare its error and latency profile with the baseline's. Hold the pass if the canary is degraded. The check spends one case, where the pass spends them all.